**`MCP_INSPECTOR_ALLOWED_HOSTS`, `ALLOWED_ORIGINS` and tunnels**

`MCP_INSPECTOR_ALLOWED_HOSTS` and `ALLOWED_ORIGINS` must not include the hostname of a tunnel to the MCP Inspector's UI port. Adding it would serve the Inspector page and its API token to anyone holding the URL, and that token guards a backend able to spawn processes on your machine. A tunnel forwards the whole port, yet with default settings and `--web`, requests under its hostname reach only the Events webhook receiver and `/healthz`. Don't use `--dev` behind a tunnel either.